**Q: I started something in a Claude Code cloud session and now I'd like to pick it up on my laptop. Is that possible, and how would I find the command?**

Yes, a cloud session can be continued locally. The command takes the session's ID:

```
claude --teleport <session id>
```

Replace `<session id>` with the ID of the cloud session and run it on your own machine. You don't need to memorize the syntax, because Claude Code 2.1.223 (August 6, 2026) added a `/teleport` hint in cloud sessions that shows how to continue locally with this command. Note that the flag is `--teleport`, passed to the `claude` command, while `/teleport` is the name of the hint in the cloud session.